An unused limit reset, the occasional offer that restores usage on eligible Claude plans, doesn't carry over to the Free plan or a lower plan. It stops being available once a cancellation or downgrade takes effect. Returning to the same plan or a higher one before the reset expires carries no guarantee of getting it back. Settings > Usage gives the answer: a reset that is listed there can be used.